**Won't feeding an agent all that extra company context through Unblocked just mean more tokens? I figured that was the trade-off they admit to.**

Unblocked claims the opposite. Its Claude marketplace listing says that code is generated "with fewer tokens and less back-and-forth." Unblocked presents this as the result of ranking, compressing and assembling context on its server before the context reaches the coding agent. The same sentence of the listing claims a further outcome: reliable code that reflects how a team actually builds software. So Unblocked names reliability, fit with the team's practice, lower token use and reduced back-and-forth together as results. These are the vendor's claims for its own plugin.